Claude Desktop, when used with Claude for Government, asks the user to sign in again once 30 days have passed since their last sign-in to it on that computer. This applies only if two other limits have not ended the session first: the idle timeout, which expires inactive sessions, and the maximum session length, which an agency or organization can set.